**From a raw ENOSPC error to a clear message**

A raw ENOSPC error no longer greets someone who launches Claude Code while the temp volume is full, because a clear message is printed in its place. When a full disk interrupts a Bash command, the result states the cause and identifies which folder needs space freed. Both behaviors are part of the disk-full handling improved in version 2.1.309.